A deputy general counsel wants the legal team to have the full plan for questioning a key witness, and she has also said she will forward it to an outside vendor. She figures that a privilege label at the top will cover both audiences.

The deposition-prep skill in Anthropic's litigation-legal plugin (claude-for-legal repository) treats that differently, since vendors are among the destinations it says waive protection. When a destination looks outside the privilege circle, the skill tells Claude to flag it and offer three choices: (a) the privileged version for legal only, (b) a sanitized version for the broader channel, or (c) both. It specifically tells Claude not to apply a privileged header silently and then help paste the output somewhere the header won't protect it. With two audiences, she could choose option (c).